Claude Opus, the recommended starting model for most coding and knowledge work, also serves as a reference point for trying other models. If Opus easily handles everything a user gives it, Sonnet may be a great fit too. If the hardest projects still fall short after raising effort on Opus (the setting for how hard the model works), the next step is to try the same task on Fable and compare the results. How a user gets Fable depends on the Claude plan.